**I heard that officials only have to say "emergency" and Anthropic skips the warrant requirement. Is that right?**

That is not how the policy works. Anthropic normally requires valid legal process, such as a validly issued subpoena or warrant, before it discloses customer or end-user information to a government. Its emergency exception has two conditions, and both apply. First, Anthropic believes there is an emergency that may result in imminent physical harm or death. Second, providing the information without delay may avert that emergency.

The test therefore rests on what Anthropic believes about the situation, not on the label a requester attaches to it. An urgent matter that carries no risk of imminent physical harm or death does not meet the first condition.